Test-driven development is the structure that Anthropic's article "How to scale agentic coding across your engineering organization" recommends for scoping work given to agentic tools. The developer first writes tests that define success: required functionality, edge cases and error handling. Implementation then proceeds incrementally, with just enough code to make one test pass at a time. The article offers this because new users sometimes hand over overly broad tasks without sufficient context and get frustrating results.